Transcripts from Gong, Granola or Slack are unlikely to contain formal brand documents, according to Tribe AI's Brand Voice plugin, though it treats them as valuable supplements. Style guides and brand guidelines almost always sit on a document storage platform: Notion, Confluence, Box, SharePoint or Google Drive. For that reason, when none of those is connected, Claude is told to halt and request at least one connection before discovery runs. The rule comes from the plugin's discover-brand skill.